**Two small helpers for conversation history**

A warehouse app asks Claude to run slow stock recounts. Its history code has grown into a tangle that scans backward through `messages` to decide whether to append or overwrite.

With async tools on the Claude Messages API, where a slow call gets a running result first and a final one later, two Python helpers and a dict keyed by `tool_use_id` replace that scan:

```python
last_results = {}

def add_response(content):
    if content:
        messages.append({"role": "assistant", "content": content})
        last_results.clear()

def add_results(results):
    if last_results:
        messages.pop()
    for result in results:
        last_results[result["tool_use_id"]] = result
    messages.append({"role": "user", "content": list(last_results.values())})
```

`add_response` stores only non-empty content, then clears the dict. A non-empty `last_results` therefore means that no response followed those results, so `add_results` pops their message and rebuilds it. Writing to an existing key swaps a recount's older result for the newer one. The model must support async tools.